**Q: My Zoom web embed is failing to join with errorCode 4012. What does that mean and how do I fix it?**

Error 4012 in the Zoom Meeting SDK for Web means the SDK app attempted an anonymous join, which is not allowed. The error-code reference in the Zoom plugin (part of Anthropic's knowledge-work-plugins repository) shows this response:

```json
{
  "meetingStatus": 3,
  "errorCode": 4012,
  "errorMessage": "Anonymous joins are not allowed for this SDK app. Authenticate the Zoom user and provide a ZAK or OBF token."
}
```

The fix is to supply an authorization token. Either generate an OBF token (App Privilege Token) through the Zoom API, or get the user's ZAK token from `/users/me/zak`. Then pass it when joining: an OBF token goes in the `obfToken` join parameter, and a ZAK token goes in the `zak` join parameter.